`tunnel.id` in the Anthropic Helm chart for MCP tunnels (research preview on Claude Platform, chart version 2.1.0) can stay empty when programmatic access is used. In that case the setup component, the chart's pre-install hook, creates a tunnel itself. The new tunnel lands in the workspace that the Workload Identity Federation rule targets, which is the organization's default workspace unless `api.wif.workspaceId` is set. Its ID and domain are stored in the `mcp-tunnel` Secret.

```yaml
tunnel:
  id: ""
```